Elena is a technical writer who uses Claude Code to update examples in a documentation repository. She cares about what she asked and what came back, and she finds the detail in between distracting. She wonders whether there is a quieter way to look at the conversation.

The `/focus` command in Claude Code gives that view. It shows just three things: her prompt, a one-line summary of the work, and the response. She types it in her session:

```
/focus
```

Version 2.1.269 of Claude Code added a spinner tip that suggests `/focus`. A spinner tip is a hint shown alongside Claude Code's spinner, so Elena may come across the suggestion there even if she never goes looking for the command.